A short wait for the text message during Claude sign-up is normal, since the phone verification code can need a few minutes to come through. Once the wait exceeds five minutes, the user should reset the verification modal and type the phone number in again, checking that it is the right one. The reset is done by clicking "Try again."